**Q: Once `SKILL.md` has passed its checks, I assume supporting files from the same MCP server can go straight to the model?**

They can't; each file gets its own check. In the MCP Skills extension (`io.modelcontextprotocol/skills`), when a skill with a manifest is active and the model asks for a supporting file, the host first resolves the URI within the retained manifest, the file list from the entry used to load the skill. It then fetches the file with `resources/read` and verifies the byte size and SHA-256 digest against that manifest.

Only after verification succeeds does the host pass the content to the model, together with its server origin. The same sequence repeats for every supporting file requested, such as `skill://code-review/references/checklist.md`.